To turn a grid of criterion scores into an ordered list of design options, each option needs a single number. That number is the weighted total: score × weight, summed per option across all the criteria. Once every option has its total, the options can be ranked. In the Claude for Manufacturing plugin, this calculation is Step 3, "Compute weighted totals and rank," of the `trade-study-report` skill.